Analysts at a security operations firm paste suspicious scripts into a triage console and wait while Claude Mythos 5.2 explains them. The firm has access because Claude Mythos 5.2 (`claude-mythos-5-2`) is offered to organizations verified through Anthropic's verification programs, such as the Cyber Verification Program. The console's developer has seen a speed option on Claude Fable 5.2 and wonders whether getting it means changing models.

No model change is needed for that. Fast mode is available for Claude Mythos 5.2 in Messages API requests, just as it is for Claude Fable 5.2, and the two models have the same capabilities. Platform coverage is the thing to check before rollout: Anthropic's fast mode availability list names every platform where Claude Mythos 5.2 has the feature, and the developer should confirm that the firm's platform is on it.